# Code review: a plugin hook pasted into managed settings

**Context:** this Claude Code command hook was copied from a plugin into managed settings on a Linux machine that the team uses for Claude Desktop SSH sessions. `token` and `mode` are the plugin's options, and `token` is a secret.

```json
{
  "type": "command",
  "command": "python3 ${CLAUDE_PLUGIN_ROOT}/scripts/guard.py ${user_config.mode} ${user_config.token}"
}
```

**Plugin variables.** A hook defined in settings doesn't receive them. Swap `CLAUDE_PLUGIN_ROOT` for the path of the folder that now holds the scripts, and write the actual value of `mode` in place of `${user_config.mode}`. Check `guard.py` as well for `CLAUDE_PLUGIN_ROOT` and `CLAUDE_PLUGIN_OPTION_<KEY>`, which need the same treatment.

**The token.** Don't substitute its value. Other users of the machine can read the hook and the scripts, so drop that argument and have `guard.py` read the token from a file that only the people the hook applies to can read. Claude runs as those people and can read the file too. Pick a token that you're willing to give to both them and Claude.

**Bare program name.** `python3` must be installed on the machine and named by a full path that sits outside users' folders. The rule covers the hook's command, each script's first line, and every call inside the scripts, such as a call to `jq`.

**Failure handling.** We want the action blocked if the hook itself fails, so add `"onFailure": "block"` beside `"command"` and test the setting.

Suggested revision, assuming `python3` is at `/usr/bin/python3` and `mode` is `strict`:

```json
{
  "type": "command",
  "command": "/usr/bin/python3 /opt/claude-hooks/scripts/guard.py strict",
  "onFailure": "block"
}
```